Sixteen tools make up one observability connector in the Claude marketplace. Nine names begin with `get_`: `get_all_datasets_keys`, `get_coverage`, `get_datasets`, `get_datasets_by_name`, `get_error_summary`, `get_key_values`, `get_keys`, `get_saved_searches` and `get_usage`. Two begin with `create_`, namely `create_monitor` and `create_saved_search`, and two with `search_`, namely `search_logs` and `search_monitors`. The remaining three are `run_saved_search`, `timeseries` and `validate_monitors`. They belong to the Bronto connector, which gives Claude direct access to live telemetry in Bronto.